**`agent.*` webhook event types (Claude API beta)**

`agent.created`, `agent.updated`, `agent.archived` and `agent.deleted` are the four agent event types in the Claude API beta webhooks. The name appears in the `type` field of the payload's `data` object. All four carry `agent_id`, a string with the ID of the agent that triggered the event, alongside `organization_id`, `workspace_id` and the deprecated `id`.